An outage of the default workspace's customer-managed encryption key doesn't disable organization webhook endpoints (Claude API, beta). They remain enabled, and deliveries start again once Anthropic can use the key. What the outage costs is the events that couldn't be delivered during it: Anthropic drops them and never sends them later. Once the key works, catch up on missed events by checking the resources behind the event groups you use.